An IT administrator rolling out Claude Code to 200 engineers keeps a wiki page of approved tool servers and asks people to copy the settings by hand. Some skip it, and others add servers that aren't on the page.

Managed MCP configuration in Claude Code addresses this. It gives an organization centralized control over which Model Context Protocol (MCP) servers, the connections to outside tools and data, its users can connect to. The mechanisms match different goals:

- `managed-mcp.json` deploys a fixed set of servers.
- `managedMcpServers` provides servers to every user.
- `allowedMcpServers` and `deniedMcpServers` restrict servers.

To stop the hand-copying, the administrator can provide the approved servers with `managedMcpServers`, and use `allowedMcpServers` or `deniedMcpServers` to restrict the rest. If the company wants one fixed server set, `managed-mcp.json` is the option that fits.